**My browser viewport is huge. The Claude API will just shrink oversized screenshots for me, right?**

Not for the browser use tool (`browser_toolset_20260801`). The API doesn't downscale toolset images. A `screenshot` or `zoom` image that exceeds your model's image size limits is rejected, and so is one that exceeds the stricter per-image limit that takes effect once a request contains more than 20 images.

Resize each image yourself before returning it. Claude's coordinates then refer to the smaller screenshot, so convert them back with the inverse of your resize factor before sending them to the browser. If you halve a screenshot's dimensions (a factor of 0.5), multiply Claude's `x` and `y` by 2: a click at (300, 200) is dispatched at (600, 400).